**A helper with a label nobody requested**

Emeka started a Claude Code session with agent teams enabled. He notices that Claude has labeled one of its helpers without checking with him, and later he wants that same helper to answer a follow-up about a schema it studied.

In a session started with agent teams enabled, Claude can give a subagent, a delegated assistant with its own context window, a name. It does this by passing a `name` parameter on the Agent tool call, and it may do so on its own without asking first. The name makes the subagent addressable, so Claude can message or resume it by name after it finishes.

In an interactive session, a named subagent spawned from the main conversation launches as a teammate instead, unless the call is a fork or passes `isolation` on the call itself.